Priya keeps the books for a small furniture importer, and her day lives inside spreadsheets. When she wants an AI's help with one, she copies a block of cells out of Excel, pastes it into a chat window, and types a long explanation of what each column means and where the numbers come from. The pasted block is only a fragment of the file, so she spends more time describing her workbook than getting help with it.

The product built for her situation is Claude in Excel, also called Claude for Excel. It is an Anthropic product for using Claude with Excel workbooks, and Claude there understands the entire workbook rather than a pasted excerpt. It is something the user installs, so Priya's first step is to install Claude for Excel.